Checking that a downloaded eligibility list file matches a published version takes two comparisons: its byte count and its SHA-256 hash, written as 64 lowercase hex characters. The Claude API supplies both reference values for every version, as `size_bytes` and `sha256`. An approved platform finds them in the response of the beta endpoint `GET /v1/user_profiles/eligibility_lists`, inside each version's `file` field, whose type is `BetaEligibilityListFile`.